Measuring each bond's spread to the yield curve, and assessing the curve environment, puts a fixed income portfolio in its rate context. The partner-built LSEG Financial Analytics Plugin asks Claude to do both, using the curve for the portfolio's primary currency. Claude obtains that curve by calling the `interest_rate_curve` tool, the last tool called in the `/review-fi-portfolio` command before the report is assembled.